Terraform 1.7 and the gcloud CLI are all that's installed on the shared admin machine at a company that builds lesson-booking assistants for music schools. An engineer there is about to arrange for the schools' retained Claude prompts and responses to be stored in the company's own bucket, and wants to know what is missing.

That arrangement is Enterprise Frontier Safeguards (EFS), in beta (Google Cloud says Preview) on Claude models on Google Cloud (Google managed). Setting it up as a platform, meaning a company that serves Claude to its own customers, calls for four tools: the gcloud CLI, the `ant` CLI, `jq`, and Terraform 1.9 or later. The machine therefore needs a Terraform upgrade, plus `ant` and `jq`. The gcloud CLI must also be signed in:

```bash
gcloud auth login
```